A logistics company runs some of its software on AWS and some on Google Cloud. Its engineers want an agent that reads shipment manifests as files, and before choosing where to build it they need to know where that works and how mature it is.

Giving files to an agent is part of Claude Managed Agents, which has beta status and is identified by the beta header `managed-agents-2026-04-01`. File support is listed as beta on four platforms: the Claude API, Amazon Bedrock, Claude Platform on AWS, and Claude Models on Google Cloud (Anthropic managed). The team therefore has options on both of its clouds, each at beta level.

One difference affects the design. The usual method is to upload through the Files API and mount the result in the session's sandbox, whereas on Amazon Bedrock sessions receive files without the Files API.